**Handover conversation: inheriting an MCP tunnel installed with programmatic access**

Two engineers go over a Helm release of MCP tunnels on Claude Platform (research preview). The release authenticates to the Tunnels API through a Workload Identity Federation rule.

**Dana:** I see no setup Job in the namespace. Did it run?

**Ravi:** It did. The setup component is a Helm pre-install hook Job. My `helm install` sat waiting until it completed, and Helm cleaned up the Job by itself after it succeeded.

**Dana:** `tunnel.id` is blank in `values.yaml`. Which tunnel is this?

**Ravi:** The one the setup component made. A blank ID makes it create a tunnel in the workspace the federation rule targets. We left `api.wif.workspaceId` unset, so that is the organization's default workspace. The ID and domain were saved in the `mcp-tunnel` Secret. This prints the domain:

```bash
kubectl -n mcp-tunnel get secret mcp-tunnel \
  -o jsonpath='{.data.tunnel-domain}' | base64 -d
```

**Dana:** And without cluster access?

**Ravi:** Open `platform.claude.com/workspaces/default/resources/mcp-tunnels` in the Console, choose the tunnel's workspace in the sidebar's workspace picker, and open the tunnel's detail page.

**Dana:** I plan to upgrade and rotate the token. With the ID still blank, do I end up with two tunnels?

**Ravi:** No. On either kind of re-run, the setup component takes the tunnel ID from that Secret and never makes another tunnel.

**Dana:** The federation rule ID shows up in Helm's release history. Should I scrub it?

**Ravi:** There is no need, since everything under `api.wif.*` is an identifier and not a secret. The `mcp-tunnel` Secret is the sensitive part, with the tunnel token and TLS private keys, so our usual Secret protections apply to this namespace.